**Raw HTTP call to Claude's IP allowlist endpoint returns 404 with a token that I know is valid. What did I miss?**

Check the beta header first. Without `anthropic-beta: admin-ip-allowlist-2026-10-22`, these Admin API endpoints return 404. So do an access token lacking the `org:admin` scope, a credential that doesn't match your organization type, an individual Claude Console account, and an organization that can't use the endpoints. If the right header and credential still fail, contact Anthropic support.

A 401 means the credential is missing, invalid, scoped to a workspace, or created for a parent organization and not in one of its organizations. A plain 403 means an Enterprise Admin API key lacks the scope, or the linked account's role can't manage the allowlist.